Reviewing a Safety Case and responding to one need different access when Enterprise Frontier Safeguards (EFS), a Claude Platform beta, stores files in your own Google Cloud Storage bucket. With EFS, your team does the reviewing. For that, it needs list and read access within your organization's folder to `transcripts/`, `review-cases/`, `review-summaries/`, `review-notices/`, and `review-responses/`. For a response, the team additionally has to create files, and the place for those files is `review-responses/`.